**Q: We still run `claude-opus-4-6` and `claude-haiku-4-5-20251001`. I figured Linked billing only covers the 5-series. Must we migrate?**

Both of those are supported. Linked billing, in beta on the Claude API, works with these models:

- Fable: `claude-fable-5-2`, `claude-fable-5-1`, `claude-fable-5`
- Mythos: `claude-mythos-5-2`, `claude-mythos-5-1`, `claude-mythos-5`, `claude-mythos-preview`
- Opus: `claude-opus-5-6`, `claude-opus-5-5`, `claude-opus-5`, `claude-opus-4-8`, `claude-opus-4-7`, `claude-opus-4-6`, `claude-opus-4-5-20251101`
- Sonnet: `claude-sonnet-5-6`, `claude-sonnet-5-5`, `claude-sonnet-5`, `claude-sonnet-4-6`
- Haiku: `claude-haiku-5-5`, `claude-haiku-4-5-20251001`

Requests that send `billing_policy` need the beta header `user-profiles-billing-2026-10-01`. Linked billing is part of Claude Platform OAuth, a prerelease Beta Service that can change and might not be suitable for production use.